**`GET /v1/compliance/transparency_log/keys`**

`GET /v1/compliance/transparency_log/keys` returns the verifier key set of the Compliance API's Access Transparency transparency log (beta): the public keys used to check signed checkpoints. The request needs the `x-api-key` and `anthropic-version` headers:

```bash
curl --fail-with-body -sS \
  "https://api.anthropic.com/v1/compliance/transparency_log/keys" \
  -H "x-api-key: $ANTHROPIC_COMPLIANCE_ACCESS_KEY" \
  -H "anthropic-version: 2026-10-21"
```

The JSON response has three top-level fields: `type`, which is always `transparency_log_keys`, `origin` and `log_keys`. The `origin` field shows the origin line that every checkpoint of the log carries, but it is informational. Checkpoints are compared against an origin that the verifier derives itself.